**Dropping Claude Code's built-in git guidance when you have your own skills**

If your own git workflow skills already cover commits and pull requests, you can stop Claude Code from supplying its built-in instructions for them. The same switch also leaves out the git status snapshot, the summary of repository state read when a conversation starts, so turning it off costs you both. That switch is the Boolean `includeGitInstructions`, which is `true` unless you change it. Any settings file accepts it: `~/.claude/settings.json`, `.claude/settings.json`, `.claude/settings.local.json`, or managed settings.

```json
{ "includeGitInstructions": false }
```